"Rename" changes the name of an individual conversation in Claude's consumer products, such as Claude Free, Pro and Max. The option is reached from inside the conversation itself: navigate to the conversation, click its current name at the top of the screen, and choose "Rename" from the options that appear. Separate instructions exist for commercial products such as Claude for Work.